**Review notes: a pull request claiming a latency win for a Claude agent**

The pull request reports that a new configuration of a Claude-powered agent finishes faster on the team's eval, run through a hill-climb loop that retests after each change. The agreed metric is time to finish, at a percentile the team chose. Four points block approval.

**The wrong value is stored.** The author filled `latency_s` in each row with the first call's timing. That suits a first-token metric. With time to finish as the metric, the row needs the whole task's seconds.

**The comparison uses a mean.** The numbers were copied from the report's latency column, which averages. Please compute the agreed percentile from `results.jsonl` for each configuration and compare those.

**The measurement does not clear noise.** All baseline runs came first and all candidate runs second, one pass each, from different machines. Configurations should be interleaved, the client and path used for measuring should stay the same, and both the kept configuration and its baseline need three full passes. If the outcome is unclear after that, "can't tell" is the result to report.

**The quality test is not the agreed one.** The description says quality is "within noise of baseline". The team set an explicit quality bar for this latency work, so that bar decides. The noise test would match it only had no bar been given. The work's set-aside tasks and its final re-run still apply and are missing here.